Suppose a judge scores answers out of 5 in a hillclimb eval. Left unstated, the top of the range is assumed to be 10 for judge and float metrics (1 for binary ones), which would not match these scores. The real maximum belongs in `scale`, a number on the `Metric` object in the hillclimb/v2 `state.json`.

```json
{ "id": "clarity", "kind": "judge", "scale": 5 }
```